**A teammate told me `auto` is the recommended permission policy everywhere in Claude Managed Agents, MCP servers included. True?**

Only partly. The recommendation for `auto`, where the server evaluates each call and runs, denies or pauses it, concerns the prebuilt agent toolset. An `mcp_toolset`, which grants access to a connected MCP server's tools, is better left on its default of `always_ask`, where the session pauses until you send a `user.tool_confirmation` event.

The reason is where the calls go. On an MCP toolset, `auto` lets calls to a third-party service run with no one reviewing them. The setting is accepted there, so you can choose it, but do so only when fewer approvals are specifically wanted.